Step 3 of the `supplier-quote-request` skill in Anthropic's Claude for Manufacturing plugin states the buyer's delivery requirements as well as the volume. These are the required first article date and the production schedule the part has to land against. The step is distinct from Step 6, whose mandated bid structure asks the supplier to quote its own lead time. The skill pulls the dates from open demand and planning data where available. Where neither exists, it asks directly and says the dates were supplied rather than sourced.